**Q: We've run scripted playbooks for years, so I'm curious: what happened when Anthropic's team stopped dictating the sequence and let Claude work an investigation its own way?**

Jackie Bow, technical lead for Anthropic's Detection Platform Engineering team, described what her team kept noticing while developing CLUE (Claude Looks Up Evidence), Anthropic's detection and response platform. "When we gave Claude latitude to explore—access to tools and a goal, rather than a rigid sequence—it often took investigation paths we wouldn't have prescribed," she said. "Sometimes those paths surfaced context we'd have missed."

Her two qualifiers differ. The unprescribed paths appeared often, while the discovery of context the team would have missed happened sometimes. This is Bow's account of her team's experience with Claude inside CLUE.